**When the sign-in provider supports dynamic client registration**

Dynamic client registration means that a sign-in provider allows apps to register themselves. If the provider behind a Model Context Protocol (MCP) server works that way, a Claude for Government administrator can have every member sign in individually the first time they use the connector, with the resulting tokens remaining on that member's machine. The **Authentication** setting for this arrangement is **OAuth (members sign in)**.